**Is there one size ceiling for everything Inference hooks sends, or does each request type have its own?**

One ceiling covers them all. A frame, meaning a request from Anthropic to your AI security server, never exceeds 64 MiB, whether it is a prompt, tool call or file frame. Requests aren't compressed.

File frames, sent for uploads under file checks (beta), vary the most with your settings. A file frame without content is small. One that carries content is about a third larger than the file itself, so at the default file size limit of 30 MiB it can reach about 40 MiB. Inference hooks are available only to Claude Enterprise organizations.